**I figured the newer Opus would cost more, so I've stayed on Claude Opus 5. What really differs in Claude Opus 5.6?**

Claude Opus 5.6 is the cheaper of the two. Here is how the current Opus model compares with the legacy one, with prices per million tokens (MTok):

| | Claude Opus 5 | Claude Opus 5.6 |
| :-- | :-- | :-- |
| Input / output per MTok | $5 / $25 | $4 / $20 |
| Reliable knowledge cutoff | May 2026 | Oct 2026 |
| Default effort (Claude API) | `high` | `medium` |
| Thinking | Adaptive | Adaptive (always on) |

Adaptive thinking means the model decides how much to think, steered by effort. The size limits match: both have a 1M-token context window and 128K max output on the synchronous Messages API.